# Naming and Describing Servers and Tools

Anthropic's mcp-builder skill sets separate conventions for what an MCP (Model Context Protocol) server is called and what its tools are called. They appear in its Node/TypeScript guide for v1 of `@modelcontextprotocol/sdk`, which is intended for projects that already use v1.

A server's name must follow the format `{service}-mcp-server`, written in lowercase with hyphens. The guide's examples are `github-mcp-server`, `jira-mcp-server` and `stripe-mcp-server`. A good name describes the service or API being integrated, stays general instead of pointing at particular features, can be inferred easily from the task description, and carries no version number or date. The version has its own field when the server is created, since the `McpServer` class receives both a name and a version:

```typescript
const server = new McpServer({
  name: "service-mcp-server",
  version: "1.0.0"
});
```

Tools use a different style. Their names are snake_case, meaning lowercase words joined by underscores, and they should be clear and oriented toward an action, as in `search_users`, `create_project` and `get_channel_info`. To keep names from overlapping, the guide asks for the service context to be included. A Slack tool is therefore `slack_send_message` and not `send_message`, a GitHub tool is `github_create_issue` and not `create_issue`, and an Asana tool is `asana_list_tasks` and not `list_tasks`.

Besides its name, every tool needs a description. JSDoc comments, the documentation comments written above JavaScript and TypeScript code, are not extracted automatically when a tool is registered with `registerTool`. The text has to be supplied explicitly in the `description` field.